Ingrid keeps her company's sales data tidy, and she is wary of an assistant that might change contact records on its own after a Monday summary. She asks what controls the edits. In the watchlist skill of the partner-built Common Room plugin (anthropics/knowledge-work-plugins), writing is the last step, titled "Write What's Approved". The skill tells Claude to write only the rows the seller picks, and only after the seller approves what will be written. If a report lists six champion moves and the seller picks two, the instruction covers those two. Afterward Claude is to report what was written and anything rejected, with the reason. That gives Ingrid's reps an account of which updates, segment additions and notes reached Common Room and which did not. Sequences, call lists and CRM exports go through the separate contact-actions skill.